Teachers need to know which mistakes to watch for and what to say when one appears. A single note placed right after the tier table covers this, describing each pattern and a prompt in no more than two sentences per tier, and skipping tiers that need none. Lessons for kindergarten through grade 5 may get one more note, the foundational literacy flag about decoding and fluency, when it applies. Both notes are note-style `callout` blocks in the English language arts plan produced by `k12-lesson-differentiation`, a skill in anthropics/k12-teacher-skills.